**The proxy in our Claude Enterprise MCP tunnel uses a server certificate we supply ourselves. A teammate says rerunning setup is our next repair step. Will setup even run?**

It won't. Whether setup runs depends on the tunnel install's certificate option, and when that option is your own server certificate, setup doesn't run. This covers every install deployed with `kubectl apply`, because `kubectl apply` requires the own-server-certificate option.

Don't confuse this with bringing your own certificate authority (CA), which is a different case: with your own CA, setup can be run, for example by adding `--set setup.force=true` on Helm. This guidance covers research preview tunnels only from release 3.0.0 onward.